**CMEK attachment and the two warnings that come with it**

CMEK attachment is the Admin API step that links a customer-managed encryption key (a key that the customer holds in AWS KMS, Google Cloud KMS, or Azure Key Vault) to a Claude Platform workspace. Two warnings apply. First, the link is permanent, and once the key is attached the action can't be undone. Second, deleting the key afterward leaves the data that it protects unrecoverable by Anthropic. Attachment is the last of three calls, after creating the external key and validating it.